**Choosing the working directory of a Claude Code session from a link**

A link can tell Claude Desktop (macOS, Windows, or Linux) which directory a new Claude Code session should work in. Only one directory takes effect today: when several are supplied, the first is applied and the others are not. The directory is given as a URL-encoded absolute path, and it isn't used until the user approves it in a confirmation dialog. The setting that does this is the optional `folder` parameter on the `claude://code/new` deep link.

```
claude://code/new?q=Fix%20the%20failing%20test&folder=%2FUsers%2Fme%2Frepo
```